**Before and after Claude Cowork at Brainlabs**

Brainlabs, a media agency, deployed Claude Cowork along with employee-written skills, which are custom automations for Claude. It followed CTO Ben Vincent's principle, "If you're doing something more than three times, you should try to automate it," which CEO Dan Gilbert wanted extended beyond engineering to the entire business. The targets were recurring jobs: creative briefs, media plan QA, client reporting and campaign data summaries. The table compares three kinds of work as Anthropic's case study and Gilbert describe them.

| Work | Before | After |
|---|---|---|
| SEO audits | Quality varied with the strategist who ran the audit. | One skill captures what to look for and what good looks like. |
| Client reporting | Strategists' hours went to mechanical assembly. | Their hours go to judgement, prioritization and client strategy. |
| Writing | A draft started from a blank page. | Drafts come out around 80% of the way there in Brainlabs's voice. |

The SEO audit skill was refined across thousands of iterations by the SEO team and rests on a context layer drawn from over a decade of agency work. "It doesn't rely on what any one strategist happens to remember on the day," Gilbert said. Brainlabs has dozens of audit skills, and each has a context layer of its own.

The writing result comes from preloading Cowork with the company style guide and each person's individual writing style. Gilbert called it "a real quality lift, especially for people whose core job isn't writing."

In Gilbert's view, the biggest gains were in the depth and consistency of the work itself. The case study says clients experience this as a different service, not a faster one, with real-time coverage and expanded capability.